For a flagged message to be actionable, a batch moderation result needs to point to the message, name the unsafe categories it violates and give the reason. Anthropic's Python example for the Claude API spells out that structure inside an f-string prompt, where literal braces are doubled:

```
{{
  "violations": [
    {{
      "id": <message id>,
      "categories": [list of violated categories],
      "explanation": <Explanation of why there's a violation>
    }}
  ]
}}
```

The inner three-field object is the shape requested for every entry of the `"violations"` array.